**Which features of the Zoom Video SDK UI Toolkit need a paid plan?**

Three components require one: `recording`, which provides cloud recording; `phone`, which lets people join by phone audio; and `caption`, which provides live translations. These names are keys in `featuresOptions`, the config object that toggles components of the Zoom Video SDK UI Toolkit on or off. The UI Toolkit reference in the partner-built Zoom plugin, from Anthropic's knowledge-work-plugins repository, marks every other component that it lists as not needing a paid plan. Those include `video`, `audio`, `share`, `chat` and `subsession`, the breakout rooms button.